**Worked example: one translation batch with the Claude Code Migration Kit**

Suppose an orchestrating Claude session is running Step 3 from the kit's `prompts/04-translation-kickoff.md`, with the batch size left at the placeholder value of 100.

*Building the queue.* Claude uses a workflow. It reads `migration/manifest.tsv` and queues every entry that has no translated file on disk yet. If an earlier session was interrupted, its finished files are already on disk and drop out of the queue, which is why reruns resume for free.

*Watching progress.* Between polls, the number of translated files on disk must go up. Say one worker shows no growth for three minutes. Claude treats it as failed, recovers its output from the journal or from disk, and reports the stall. The prompt puts it this way: "Stalls are yours to heal, not mine to notice."

*Reaching the batch gate.* Claude reports burndown and estimates how long the next step will take, in both wall-clock and active-attention minutes, from the batch timings it just measured. The next step is the survey build, or Steps 5–6 if Step 4 dissolved.

*Logging cost.* Claude appends one timestamped line for the step to `migration/cost-log.tsv`. If the file is absent, it is created with this header, where `\t` stands for a tab:

```
step\ttimestamp\twall_clock_min\ttokens\tsubagents\tmodel
```

Rows are plain tab-separated values with no `key=` prefixes. The kit's sample of a valid row is:

```
3	2026-06-11T14:02Z	21	2035336	35	claude-sonnet-4-6
```

Real values go in where they are available, and `unknown` fills any column where they are not.